**Q: Weird one. I added two sensitivity labels to our block list, and now Claude can't open OneNote pages, and search results have lost their previews. Did I break something?**

Nothing is broken; both are effects of having a list. Once a Microsoft Purview sensitivity label list is set on the local Microsoft 365 connector in Claude Desktop, the connector blocks all OneNote, Loop, and Whiteboard items. It also blocks any item it checks whose label it can't read, such as a password-encrypted file. The missing previews come from the same setting: results of a file search or a whole-mailbox search stop showing text excerpts. These effects come on top of blocking the content that carries your two listed labels.